**Q: Are "join requests" and "join proposals" the same thing in compliance activities? I see both phrases and can't tell which to filter on.**

They are separate groups of activity types in the Compliance API feed (`GET /v1/compliance/activities`).

A join request is a user asking to join an organization. It appears as `org_join_request_created`, and outcomes are logged as `org_join_request_approved` (an admin approved it), `org_join_request_instant_approved` (it was instantly approved), `org_join_request_dismissed` (an admin dismissed it) and `org_join_requests_bulk_dismissed` (an admin dismissed requests in bulk).

A join proposal concerns a parent organization. `org_parent_join_proposal_created` records the proposal being created, and `org_join_proposal_decided` records the approve or reject decision. The decision type has no `parent` in its name, so it is easy to miss.